**Where in the Sign in with Claude setup do I enable refresh tokens? Settings, code, or both?**

Both, starting with settings. Open your app's **Permissions** tab and turn on **Offline access**. Then change Step 1 of the flow, the authorization request, by adding `offline_access` to `scope`. If you currently request `openid email`, the field in a Python request body becomes:

```python
"scope": "openid email offline_access",
```

Users will notice the change: Claude's approval page now asks them to let your app keep this access without signing in again. After that, the response to your code exchange includes a `refresh_token`, which lets your app obtain new ID tokens without sending the user back to Claude. Sign in with Claude is a beta service, so parameters and behavior can change.